"Data protection in Amazon Bedrock" is the AWS documentation to read for details on data handling in Claude in Amazon Bedrock (`bedrock-mantle`), because Amazon Bedrock governs that handling. Support also comes from the AWS side, through AWS Support or your AWS account team. A support request should carry your AWS account ID along with the `request-id` from any failed API responses.